**Q: My understanding is that the Polly plugin for Claude only sets up the poll, and then I have to go to another tool to look at the answers. Is that right?**

That's mistaken, going by Polly's listing in the Claude marketplace. The listing says users can create an activity and then retrieve and analyze the results "without switching between tools." Both halves of the job are covered, the setup and the follow-up. The activities it names are polls, surveys, recurring standups, live Q&A, team check-ins and other interactive experiences. So someone who creates a team check-in through Polly can also pull up the results and analyze them in Claude.